**Who sets the heartbeat interval on an MCP event stream? I expected a fixed number in the spec.**

It is negotiated rather than fixed. Under the MCP Events extension (SEP-3415, created 2026-10-05, Final), the client suggests a heartbeat interval and the server grants one, and the server's answer is authoritative. Webhook TTLs use the same suggest-and-grant pattern. A fixed interval was rejected because each side has constraints the other can't see. A client on a flaky network wants to notice disconnects sooner, a mobile client wants fewer wake-ups, and a server wants to bound the work it spends on idle streams. Either side may also sit behind an intermediary that closes idle connections.